**Which Helm versions should our CI image steer clear of for self-hosted Claude Managed Agents?**

Avoid Helm 4.0.0 through 4.1.0 if your cluster runs GKE 1.36.3-gke.1767000 or later. The problem doesn't show on the first day. With those Helm versions the sandbox chart, `cma-sandboxes`, which runs the dispatcher and the sandbox pods, installs, but it can refuse a later `helm upgrade`.

That matters because you apply later changes to your values with an upgrade such as this one:

```bash
helm upgrade cma kubernetes/chart --namespace cma -f cma-values.yaml --wait
```

Pick a Helm version outside that range before the first install.